**If my Managed Agents sandbox runs on my servers, do skills and memory stores stay local along with the files?**

They don't. In Claude Managed Agents (beta), a self-hosted sandbox keeps two things on your worker, the program you run to execute the agent's tool calls: the sandbox's files and its processes. Four things still reach Anthropic:

- the conversation history
- tool results
- skills
- memory stores

A cloud environment, where Anthropic runs the sandbox, sends those same four items plus the sandbox's files and state. The gap between the two options is therefore the sandbox's own contents. One platform condition applies to memory stores: on Claude Platform on AWS and Claude Models on Google Cloud (Anthropic managed), only sessions in a cloud environment can use them.